The head of IT at a consulting firm is reviewing a proposal to let Claude read content held in iManage. She has two questions for the project team. Will access follow permissions, and can it be audited? She also knows the firm's plans for AI will keep changing, so she wants an answer that is meant to hold over time.

The iManage Work listing in the Claude marketplace speaks to these points. It says that the iManage Work Connector for MCP lets an organization "ensure permission-bound, auditable Claude access as your AI strategy evolves." Permission-bound means that Claude's access is limited by permissions, and auditable means that it can be examined. The statement is the listing's own claim about the connector, and the team can cite it as such in their reply.